A new data science team has joined Devon's company, and its lead wants everyone working with Claude by Monday. Devon, the administrator, assumes that creating a team entry and adding names will finish the job.

In a Claude Enterprise deployment, a change to one setting cascades to the decisions below it. Adding a group is a Structure change, and four more settings have to follow before anyone in that group goes live:

- a surface grant, which says which Claude products the group can use (Access)
- a connector scope for the group (Access)
- a spend cap (Spend)
- a dashboard filter, so the group's adoption can be read separately (Visibility)

Devon tells the team lead that Monday depends on all four being set, and he works through them before opening access.